The engineering lead at a travel-itinerary service can send prompts, run batches and manage files without trouble. When he tries to pull usage analytics for a monthly planning meeting, he is refused with HTTP 403.

He holds `roles/claude.user` on Claude Models on Google Cloud (Anthropic managed). That IAM role spans permissions on workspace resources. Some permissions are instead checked on the Anthropic organization, and `usageAnalytics.list` is one of them.

The predefined role that reaches that level is `roles/claude.admin`, displayed as Claude Admin. It keeps everything in `roles/claude.user` and adds the organization-level permissions, for example `externalKeys.*` and `usageAnalytics.list`. Because the role includes all of Claude User, he loses none of his current abilities by switching. The grant is made on the Google Cloud project, even though the added permissions are checked on the Anthropic organization.